**Why commits per model in Claude Code are an estimate**

One Claude Code session can use several models, so no exact per-model count of commits is possible from its OpenTelemetry metrics. An approximate breakdown comes from matching commits with the token or cost metrics from the same session. Auxiliary requests and subagent requests would distort that match by assigning commits to models that never made them, so restrict the token or cost side to the `"main"` value of `query_source`. The attribute to match on is `session.id`.